**Why is there no Claude Tag API ID for one of our Slack channels? It exists in Slack, and I want to attach a Bundle to it.**

Existing in Slack isn't enough. The Claude Tag API gives an ID only to channels and workspaces that are set up in Claude Tag, so check whether this channel has been set up. Attaching a Bundle, the named set of access that Claude uses in Slack, requires that ID, and the attach request never sets a channel up for you. Set the channel up first, find its `slch_` ID (which differs from Slack's own ID), and then attach. This API is in beta for Claude Enterprise organizations only.